The screening memo is finished, and an IP specialist at a battery manufacturer now has to write to someone: a search firm, the inventor, or outside counsel. The invention-intake skill in Anthropic's claude-for-legal ip-legal plugin ends its memo with five choices, and Claude offers to draft the document for whichever she picks.

1. Commission the prior-art search: a search request with the claim concepts, inventors, technology classification and any known references.
2. Go back to the inventor for more facts: follow-up questions on the open items.
3. Route to outside counsel for § 101 or patent-vs-trade-secret judgment: a transmittal summarizing the findings and the judgment needed.
4. Decline and send the standard thank-you: the inventor thank-you, with the disclosure archived alongside the declination reason.
5. Flag for trade secret instead: a note to whoever owns trade-secret classification explaining why that approach fits better.